# Three Claude Code messages where nothing was run or changed

Several Claude Code errors report that a step was declined before it had any effect. The three below come from git, from file editing and from artifact publishing.

**The git stand-in on macOS.** When the developer tools that provide git aren't installed, the git that Claude Code finds is Apple's stand-in at `/usr/bin/git`. Claude Code doesn't launch that stand-in. It shows this text, which can be embedded in a longer message:

```text
git is not installed on this Mac. To install it, run xcode-select --install, then try again.
```

Open Terminal, run `xcode-select --install`, complete the installation it starts, and then repeat the action in Claude Code.

**A file that doesn't decode.** When Claude points the Edit, Write or NotebookEdit tool at a file whose bytes aren't decodable as UTF-8, the tool result begins `File is not valid UTF-8`. The file may use a legacy encoding such as Windows-1252, Shift-JIS or GBK, it may be UTF-8 with damaged or cut-off characters, or it may be binary. Claude Code refuses the change and writes no bytes, so the file on disk is the same as before the call.

**A one-step artifact update.** A one-step update is a small change to an artifact's file that is included in the publish itself. Claude Code disallows these updates while the session has a `PreToolUse` hook or a mod on `Edit` or `Write`. The Artifact tool result then starts:

```text
Refusing to apply edits to <path>: a hook is configured for file edits in this session
```

In that case the publish didn't happen and the file wasn't modified.